Ninety days is the shortest gap that the Model Context Protocol (MCP) allows between a specification feature becoming Deprecated and that feature's earliest removal. The normal minimum is twelve months, and it can be cut only when the feature poses an active security risk (an unmitigable vulnerability that has a published security advisory or documented exploitation in the wild) and Core Maintainers approve. MCP's Feature Lifecycle and Deprecation policy names this shortened path expedited removal.